An observability engineer built a dashboard from Claude Code's detailed beta tracing, and one panel reads the model's output from request spans. After an update, the panel is empty although requests are still being traced.

His environment contains this line:

```bash
OTEL_LOG_ASSISTANT_RESPONSES=0
```

Claude Code 2.1.354 changed detailed beta tracing so that this value also leaves the `response.model_output` attribute off request spans. His panel depends on that attribute, which is why it went blank.

To keep `response.model_output` on request spans, he can unset `OTEL_LOG_ASSISTANT_RESPONSES` or set it to `1`:

```bash
OTEL_LOG_ASSISTANT_RESPONSES=1
```

If he leaves the value at `0`, the attribute stays off the spans and the panel has nothing to read.